A value beginning with `sk-ant-oat01-` in the configuration of a Claude Managed Agents worker grants access to a single self-hosted environment's work queue, so a second environment's queue is outside its scope. It comes from the Console, where you choose "Generate environment key", and the worker receives it as `ANTHROPIC_ENVIRONMENT_KEY`. On Claude Platform on AWS this kind of key does not work, and workers use AWS IAM (SigV4) or an AWS-Console-generated API key. Claude Models on Google Cloud (Anthropic managed) also doesn't accept it, and workers there present Google Cloud credentials.